**Q: I'm new to the Claude Messages API and my parser only expects text. What else can come back when Claude reasons first?**

A response with thinking, Claude's reasoning ahead of the answer, can hold thinking blocks and redacted thinking blocks. These blocks come with summaries and signatures, they can be streamed, and they can be sent back in later requests. Return them unchanged, even empty ones.

Branch on each block's type. In this Python SDK example with Claude Opus 5.6, `"display": "summarized"` fills thinking blocks with a readable summary:

```python
import anthropic

client = anthropic.Anthropic()

response = client.messages.create(
    model="claude-opus-5-6",
    max_tokens=16000,
    thinking={"type": "adaptive", "display": "summarized"},
    messages=[{"role": "user", "content": "Is 25% off then $15 off cheaper than the reverse?"}],
)

for block in response.content:
    if block.type == "thinking":
        print(block.thinking)
    elif block.type == "text":
        print(block.text)
```